To find a finished session's working trees, a `post-session` lifecycle hook on a Claude Code self-hosted runner splits `CLAUDE_RUNNER_WORKSPACE_PATHS` on colons; the paths are absolute, and zero-repo sessions leave it empty. The debug log, on disk while the hook runs, is at `CLAUDE_RUNNER_DEBUG_LOG_PATH`. The ID comes tagged (`session_...`) in `CLAUDE_RUNNER_SESSION_ID` and as a canonical UUID in `CLAUDE_RUNNER_SESSION_UUID`. How the session ended is in `CLAUDE_RUNNER_EXIT_REASON`, and session-scoped calls use `CLAUDE_RUNNER_API_BASE_URL`. From v2.1.280, git settings fixed by the runner arrive through `GIT_CONFIG_COUNT`, `GIT_CONFIG_KEY_n`, and `GIT_CONFIG_VALUE_n`. Self-hosted environments are in public beta on Team and Enterprise plans.